Automating at least 25% of all support tickets was the plan of an unnamed leading consumer software company, which tied the goal to a company-wide growth push. Anthropic's case study of Assembled says this company needed just two weeks to see material improvement on two measures, customer satisfaction score (CSAT) and average handle time per case. The product it had started using was Assembled Assist, which is built on Claude.